**A string where the tool schema expected something else**

An application using Claude tools with streaming might receive a value wrapped in a string that does not fit its expected schema. One possible origin is malformed output in the arguments, for example `undefined` written for a numeric `word_count`. The API notices the error and can potentially put the offending values inside strings. This behavior belongs to the Anthropic API's JSON validation, which runs by default and is disabled by fine-grained tool calling.